"A link the review can't parse" is one cause for which Claude Code's Code Review skips a `REVIEW.md`, the file of review instructions in a repository. It refers to a malformed Markdown link in the file, and you resolve it by fixing the link or removing it. The **Claude Code Review** check run message to associate with it is "they link to a file this pull request modifies, or carry more links than the review checks". With the root `REVIEW.md`, also examine the files it includes.